An allocation of 0 on the Seats page of the Claude for government tenant admin portal keeps an organization off a seat tier. It works because an organization can place people on a tier from the pool only while it holds seats on that tier. Someone who can change the billing account's allocations enters 0 under each excluded organization's name and clicks its **Save**. An organization that uses the tier must be moved to another tier beforehand.